Novelists upload whole manuscripts to a continuity checker that flags a character whose eyes change color between chapters. It runs on Claude Haiku 5.5, with processing kept in the US. The developer's estimator adds 10 percent for short stories but leaves long novels at the plain long-prompt price, assuming that the two surcharges can't stack.

They do stack. Claude Haiku 5.5 has higher long-context prices for prompts over 100,000 tokens, and US-only inference, requested with `inference_geo: "us"` on the Messages API, multiplies those higher prices by 1.1x as well.

The estimator should work in two steps. First it picks the Haiku 5.5 rate that matches the prompt size, using the higher one above 100,000 tokens. Then it multiplies by 1.1 if the request used `"us"`. Requests sent with `inference_geo: "global"` skip the second step.